Mei builds a tool that weighs complicated equipment warranty disputes. The screen shows only a verdict and a short reason, but reaching the verdict takes careful thought. She is about to add "answer in two lines" to her Claude API prompt.

That instruction cuts reasoning along with the answer. In the Claude Cookbook on latency optimization (November 2, 2026, baseline model Opus 5.5), asking for two lines lowered thinking from about 2,100 tokens to about 300.

For deep reasoning with a brief output, Mei should control the two separately. Structured outputs handle the answer: a JSON schema sent in `output_config.format` constrains the reply to only that JSON. The effort setting controls how much the model thinks. The first request with a new schema takes longer, and the rules built from it stay cached for 24 hours after last use, so her schema should stay stable.